A nightly job that emails each Claude project's creator has started crashing on a handful of records. Darnell, the developer on call, finds that his code reaches for an email address inside a value that is null.

The job reads from the Claude Compliance API's "Get project details" endpoint, `GET /v1/compliance/apps/projects/{project_id}`. Its `user` field describes the project's creator with two strings, `id` (a tagged ID) and `email_address`:

```json
"user": {
  "id": "user_01WxYzAbCdEfGhJkMnPqRsTu",
  "email_address": "jane.doe@example.com"
}
```

The whole object is null in two situations: the creator's account has been deleted, or the creator is no longer a member of an organization that the API key may read. Darnell needs a null check on `user` before touching `email_address`, and his fallback message should allow for either cause.